**New to this. What states can a region's encryption key be in for Claude on Google Cloud's Agent Platform?**

There are five. In the Claude API beta for Google-managed project data controls, an enabled `cmek` (customer-managed encryption key) control has a `status` map, and each region's `type` is one of these:

- `not_configured`: the region has no key set.
- `pending`: the region is validating the key, or the key passed and is not yet applied. `error` explains the latest failed validation attempt and is `null` if none failed.
- `active`: the key passed validation and the region applies it.
- `failed`: validation retries stopped before the key passed.
- `suspended`: Anthropic withdrew or paused approval of customer-managed keys for the project, so the control is not applied.